Before building a separate connector for security control attestations, look at the query that the current Compliance API integration sends. If it requests the whole Activity Feed, attestation changes are already among the activities that it receives. If it names specific types and omits `org_security_control_attestation_updated`, those Security posture activities are excluded from its responses. An attestation here is a person's recorded statement about a control, a recommended setting or practice. The parameter that decides between the two cases is `activity_types[]` on `GET /v1/compliance/activities`.